**Q: Claude's response contains several tool calls. Does the Ruby MCP tutorial client run only the first? And do I need to resend the tool definitions afterward?**

It runs all of them, and yes, the tools go along again. In the tool loop of the Ruby client from the Model Context Protocol (MCP) "Build an MCP client" tutorial, every tool call that Claude requests is executed through the MCP server. The client then sends Claude the assistant turn plus all the tool results, which travel as `tool_result` blocks in a single user message.

The `chat` helper attaches the tools on each call, so Claude can keep calling them across turns:

```ruby
def chat(messages, tools)
  anthropic_client.messages.create(
    model: ANTHROPIC_MODEL,
    max_tokens: MAX_TOKENS,
    messages: messages,
    tools: tools
  )
end
```